Code that branches on why Anthropic viewed or preserved content has exactly four cases to handle: `safety_review`, `incident_response`, `policy_violation_investigation` and `csae_report`. The set is closed, and Anthropic will revise its Access Transparency documentation in the event that it adds a new value. On Claude Platform, these values arrive with Access Transparency events (`anthropic_access` and `cmek_preserve`) on the Compliance API Activity Feed, in the enum field named `reason_code`.